**Our school hasn't got the Learning Commons connector working yet. Can k12-lesson-plan-creation still write ELA and science plans, and how would a reader tell the difference?**

It can. When the Learning Commons Knowledge Graph is not connected, the `k12-lesson-plan-creation` skill from Anthropic's k12-teacher-skills repository tells Claude to draft from best knowledge and add a footer that discloses this. The wording depends on the subject.

English Language Arts plans carry: "Generated without the Learning Commons Knowledge Graph. Standards and misconceptions reflect general best practice."

Science plans carry: "Generated without the Learning Commons Knowledge Graph. Standards and OpenSciEd alignment reflect general best practice."